A restaurant group's developer ships a menu card that displays correctly in chat, but tapping it does nothing. His markup puts click code directly in HTML attributes, and elsewhere he turns the tool's text into an object by evaluating it, which throws errors.

Both problems come from the restrictions on MCP app widget iframes, listed by the `build-mcp-app` skill in the mcp-server-dev plugin (anthropics/claude-plugins-official). Inline event handlers are blocked, so a widget can render while its JS doesn't run. He should use `addEventListener` and never `onclick="..."` in HTML. The script-src restriction of the Content-Security-Policy makes `eval` and `new Function` error, so he should drop them and use `JSON.parse` for data.

```js
card.querySelector("a").addEventListener("click", (e) => {
  e.preventDefault();
  app.openLink({ url: e.currentTarget.href });
});

app.ontoolresult = ({ content }) => {
  const data = JSON.parse(content[0].text);
  renderUI(data);
};
```